**Q: I've generated `ca.crt` and `ca.key` for our Claude Enterprise MCP tunnel. How do I wire them into the Docker Compose stack?**

Start by adding the certificate authority (CA) to the tunnel with an Owner. Next, in `docker-compose.yaml`, replace the `setup` service's `--register-ca` line with this one:

```yaml
      - --ca-dir=/data/own-ca
```

From the deployment directory, copy the CA in and run the setup component:

```bash
sudo install -d -m 0700 -o 65532 -g 65532 data/own-ca &&
  sudo install -m 0400 -o 65532 -g 65532 /path/to/ca.crt /path/to/ca.key data/own-ca/ &&
  docker compose run --rm -T setup
```

The directory gets mode 0700, the files get 0400, and both belong to 65532. Afterward, move the original `ca.key` from where you created it to your secrets manager. Keep the copy in `data/own-ca`, because setup reads it.